Cube Software is a listing in the Claude marketplace on claude.com. It brings Cube financial context into Claude so that users can analyze performance, model scenarios and move decisions into action. The listing states that a user's Cube permissions are enforced on every request. The connection runs through the Cube MCP server, where MCP stands for Model Context Protocol.